# Decision guide: choosing a minimum TypeScript Agent SDK version

The TypeScript Agent SDK bundles a Claude Code binary, and the patch numbers match: SDK v0.3.191 bundles Claude Code v2.1.191. A feature that requires a Claude Code version needs the SDK release with the same patch number or later. Find the highest requirement below that your app depends on.

**Live hook output at startup: Claude Code v2.1.204.** Versions v2.1.169 through v2.1.203 sent hook started, progress and response messages in one batch once a `SessionStart` or `Setup` hook had finished. Version v2.1.204 brought back live delivery.

**Reporting what a rewind skipped: Claude Code v2.1.216.** `rewindFiles()` produces a `RewindFilesResult` with a required `canRewind` boolean and optional `error`, `filesChanged`, `insertions`, `deletions` and `skippedLinks`. This version requirement applies to `skippedLinks`, the number of tracked paths, such as symlinks, skipped for link safety.

The remaining entries concern `SDKTaskNotificationMessage`, which announces that a background task ended.

**Files from backgrounded MCP tools: Agent SDK v0.3.257.** A `completed` notification lists files returned by reference in `resource_links`, as `SDKMcpResourceLink` entries under the 50-link and 64 KiB limits that also govern `tool_use_result.resourceLinks`. Results without links and tasks other than MCP tool calls don't have the field.

**Explaining tasks closed on resume: Agent SDK v0.3.273.** The `reason` field tells why a resumed process closed an earlier process's task. With `worker_restart`, the task's process restarted in a Remote Control or cloud session (including one on a self-hosted runner), and the status is `"stopped"`.

**Detecting tasks with no recorded end: Agent SDK v0.3.337.** `reason: "unfinished_at_resume"` means the resumed transcript lacks the task's ending, with status `"stopped"` or `"failed"`. Here `task_type` is `"local_agent"` for subagents, `"local_workflow"` for workflows, and absent for Bash commands and Monitor watches.